The orchestrator's prompt in a Managed Agents multiagent team is where the orchestrator learns how its workers behave. Nothing on the server shows it the workers' prompts, so their behavior has to be described there accurately. The orchestrator pattern, in which a frontier model plans and synthesizes while cheap workers do the token-heavy reading, depends on that description for its economics.